**Q: I set `ANTHROPIC_BASE_URL` to redirect `ant`, but with my Google Cloud credentials it has no effect. Same with `--base-url` on AWS. What am I missing?**

Those two settings aren't used on either platform. The `ant` CLI sends Google credentials only to the Google Cloud gateway, and AWS credentials only to the Claude Platform on AWS gateway, so it skips `--base-url` and `ANTHROPIC_BASE_URL` in both cases. Each gateway URL has its own override instead:

- For Claude Models on Google Cloud (Anthropic managed), use `--google-cloud-base-url` or the `ANTHROPIC_GOOGLE_CLOUD_BASE_URL` environment variable.
- For Claude Platform on AWS, use `--aws-base-url` or the `ANTHROPIC_AWS_BASE_URL` environment variable.

Move your URL to the setting that matches the platform you are on, and it overrides that gateway's URL.